A bus-timetable app's Claude Haiku 4.5 agent read the feed files and found departure times stored in local time. The stronger model it consulted recommended a fix assuming UTC, and the agent quietly dropped its own finding.

This exchange runs through the advisor tool (beta header `advisor-tool-2026-03-01`), which lets an executor model consult an advisor model that reads the conversation. Anthropic's Haiku coding prompt, meant for predominantly coding or write workloads, asks for the disagreement to be raised openly:

```text
If you've already retrieved data pointing one way and the advisor points another: don't silently switch. Surface the conflict in one more advisor call -- "I found X, you suggest Y, which constraint breaks the tie?" The advisor saw your evidence but may have underweighted it; a reconcile call is cheaper than committing to the wrong branch.
```

Here the agent would state that the files show local time, note the UTC suggestion, and call the advisor again before editing the parser.